**The Finance Plugin for Claude: An Overview**

Finance is a plugin in the Claude plugin marketplace, found at claude.com/marketplace/plugins/finance and filed under the Finance category. Its listing describes it as a way to streamline finance and accounting workflows, ranging from journal entries and reconciliation to financial statements and variance analysis, with the aim of speeding up audit prep and month-end close. The plugin holds the Verified developer tier. A Verified plugin comes from a developer whose identity Anthropic has verified.

Six kinds of work fall within its scope: month-end close, journal entry preparation, account reconciliation, financial statement generation, variance analysis and SOX (Sarbanes-Oxley) audit workflows. Taken together, these assist with the full close cycle, starting with booking accruals and running through to generating the P&L, the profit and loss statement.

The plugin includes eight skills:

1. audit-support
2. close-management
3. financial-statements
4. journal-entry
5. journal-entry-prep
6. reconciliation
7. sox-testing
8. variance-analysis

Data can reach the plugin in two ways. A team can connect its ERP (enterprise resource planning system), its data warehouse and its spreadsheet tools through MCP, the Model Context Protocol, which gives direct data access. A team can also paste data and upload files for analysis.

One condition applies to everything Finance produces. The listing states: "All outputs should be reviewed by qualified financial professionals before use in reporting or filings."